Having to restate project details, deadlines, and tools again and again is how most AI interactions start, according to Anthropic, which compared the experience to starting from scratch on each occasion. That problem was the rationale Anthropic gave on July 14, 2025 for letting users connect Claude to their apps so that it gains access to their work context. The product it introduced for this was the Claude connectors directory.